# Downloading a Plugin Version Archive from the Plugins API

Anthropic's Plugins API lets an organization retrieve the files of a particular plugin version. The operation is called Download Plugin Version Archive:

```
GET /v1/organizations/plugins/{plugin_id}/versions/{version}/content
```

It returns one version's `.zip` archive exactly as stored.

**Who can use it.** Only Claude Enterprise organizations have the Plugins API. Claude Platform (Claude Console) organizations cannot use it, and neither can organizations that have HIPAA readiness enabled.

**Identifying the version.** Two path parameters select what to download. `plugin_id` is the ID of the Plugin and starts with `plugin_`. `version` is the ID of the Plugin Version and starts with `pluginver_`. A concrete version ID is required, because this endpoint does not accept `latest` as the value of `version`.

**What comes back.** The body of a successful response is the archive itself, with `Content-Type: application/zip`. It is sent as an attachment, and the attachment's filename is derived from the Plugin's name. That filename is not unique, so a client that saves archives should build its own names from the plugin ID and version ID in the request path.

**Whose plugin it is.** Plugins can be owned by the organization or can come from a member's personal plugin marketplace, and the two kinds differ in how downloads are recorded. A download from a member's personal marketplace can be recorded on the Compliance API activity feed, though only while activity events are captured for the plugin's organization, and without a guarantee even then. A download of an organization-owned plugin is not recorded there.